**How do I end a Zoom RTMS stream from my backend without waiting for the meeting to stop?**

Send a `STREAM_CLOSE_REQ` message on that stream's signaling WebSocket. The RTMS lifecycle flow document in the partner-built Zoom plugin (anthropics/knowledge-work-plugins repository) describes this as an optional, client-initiated graceful close. The message has `msg_type` 21 and carries the stream's `rtms_stream_id`:

```javascript
function closeStream(streamId) {
  const signalingWs = signalingConnections.get(streamId);
  if (!signalingWs) return;

  signalingWs.send(JSON.stringify({
    msg_type: 21, // STREAM_CLOSE_REQ
    rtms_stream_id: streamId
  }));
}
```

Here `signalingConnections` holds the open signaling sockets by stream ID, and the function does nothing if none exists for that stream. After sending the request, expect RTMS to answer with a `STREAM_CLOSE_RESP`, and then normal socket teardown follows.